A bouldering gym's app marks holds on wall photos using positions from Claude, after a pile of correction factors tuned by eye. The most reliable approach removes them: resize before uploading, so that the photo sent is the photo Claude processes.

1. Resize to the dimensions from Anthropic's Python helper below. Defaults suit standard-tier models; high-resolution-tier models need `max_edge=2576, max_tokens=4784`.
2. Send the photo unpadded. Claude pads it, and padding leaves the coordinate origin in place.
3. Request pixel coordinates explicitly: "Return the center of each red hold as `[x, y]` in pixel coordinates."
4. Apply the values directly to the sent photo, with no conversion.

```python
import math

def count_image_tokens(width, height):
    return math.ceil(width / 28) * math.ceil(height / 28)

def resized_size(width, height, max_edge=1568, max_tokens=1568):
    def fits(w, h):
        return (
            math.ceil(w / 28) * 28 <= max_edge
            and math.ceil(h / 28) * 28 <= max_edge
            and count_image_tokens(w, h) <= max_tokens
        )

    if fits(width, height):
        return (width, height)
    if height > width:
        resized_h, resized_w = resized_size(height, width, max_edge, max_tokens)
        return (resized_w, resized_h)

    aspect_ratio = width / height
    lo, hi = 1, width
    while lo + 1 < hi:
        mid = (lo + hi) // 2
        if fits(mid, max(round(mid / aspect_ratio), 1)):
            lo = mid
        else:
            hi = mid
    return (lo, max(round(lo / aspect_ratio), 1))
```